**Softr connector: workflow tools**

The Softr connector for Claude includes tools for workflows, the multi-step automations that Claude can build in the AI app builder Softr using triggers, actions and branching logic. Among the workflow tools in its Claude marketplace listing are `create_workflow`, `add_node`, `add_branch_node`, `create_branch` and `delete_node`.